A Pro user who came back to a Claude Code session with an expired prompt cache began seeing, as of version 2.1.92 on April 4, 2026, a footer hint estimating how many tokens the next turn would send uncached. For subscription users who want figures split by model and by cache hits, the same release put that breakdown in the `/cost` command.